**Ending notice: sent to the agent, absent from the stream**

The ending notice is what the server sends an agent in Claude Managed Agents (beta) after a dynamic workflow run emits `workflow_run.status_ended`. It is not an event, so it never appears on any event stream, and waiting for an `agent.thread_message_received` from the run is pointless. What the stream does carry is the agent's turn on the notice, whose events arrive in the usual way. Runs ended by the session being archived or terminated produce no notice and no turn.